When a legal entity contributes to Anthropic's claude-tag-plugins project, it counts as one Contributor together with every entity that controls it, that it controls, or that shares common control with it. The party making the agreement is either the copyright owner or a legal entity that the copyright owner has authorized. Version 2.2 of the project's Individual Contributor License Agreement refers to this party as "You".